**Today my travel helper calls just a weather tool. Next sprint it'll also call flights and hotels. Does adaptive thinking on the Claude API suit only one of those setups?**

It suits both. Adaptive thinking on the Claude API works together with tool use when there is one tool call, as in your weather version, and when there are several, as in the version that adds flights and hotels.

Anthropic's cookbook entry "Use thinking with tools" covers combining adaptive thinking with one or several tool calls. It also covers a task that comes with the combination: passing thinking blocks, the blocks that carry Claude's reasoning, back correctly.